**Lists inside `match` on a Claude Tag domain update**

The lists in `match`, such as `ports`, `methods`, and `path_patterns`, define which requests a Claude Tag domain entry (an allow or block entry in a Bundle) applies to. When an update includes one of these lists, the new list replaces the stored one in full, so the items are not merged. An entry whose `path_patterns` holds `^/docs/` and that receives an update with only `^/help/` ends up with `^/help/` alone. Lists that the update omits are untouched. This behavior belongs to the Claude Tag API, which is in beta and open only to Claude Enterprise organizations.